**How large an MCP tool response can be in Claude Code**

Claude Code limits an MCP (Model Context Protocol) tool's response to 25000 tokens unless told otherwise. The environment variable that changes the figure is `MAX_MCP_OUTPUT_TOKENS`. It doesn't govern text from every tool, because tools declaring `anthropic/maxResultSizeChars` have their text measured against that declared character limit. Images get no such exemption: the token maximum still covers image content, even from tools that carry the annotation.